A two-person team runs a recipe-planning app on Microsoft Foundry. Now and then Claude declines a request, and the developers have started sketching their own loop that catches the decline and resends the request to a second model. They also wonder whether that loop would survive a later move to Amazon Bedrock.

Claude Platform already has this in its SDKs as client-side fallback, a middleware that retries a refused request on the fallback models that the developer lists. The team supplies the list, and the SDK handles the retry. The feature is in beta, and the beta covers both of their clouds. It is available on the Claude API, Amazon Bedrock (including bedrock-runtime), Claude Platform on AWS, Claude Models on Google Cloud (Anthropic managed and Google managed alike), and Microsoft Foundry.